Secure deployment is the Claude Agent SDK topic that deals with protecting a hosted agent. It spans three areas: network controls, credential management, and isolation hardening. These areas matter for self-hosting because the SDK spawns a `claude` CLI subprocess that owns a shell, a working directory, and session files on disk, all on infrastructure that the operator runs.